**Spent twenty minutes in the API overview trying to see how Claude Opus 5.6 stacks up against Claude Sonnet 5.6 before we migrate. Am I looking in the wrong place?**

Yes, try the Models overview. The Claude Platform documentation splits these two needs between two references. When you want performance comparisons between Claude models during a migration, the Models overview is the one to review. The API overview, where you have been reading, is the reference for detailed specifications of the Claude API. A practical order for your case is to use the Models overview while choosing between Claude Opus 5.6 and Claude Sonnet 5.6, then return to the API overview when you need specification details for the integration itself.